**I'm about to add the Griffin31 plugin to Claude, and I'd like to know what I'm getting first. My understanding is that it's one connector plus a couple of skills. Have I got that right?**

Yes. The Griffin31 plugin's marketplace listing shows three components under "What's included". One is a connector, also named Griffin31, which connects to `api.griffin31.ai`. The other two are skills, named `get-started` and `remediate`. The `get-started` skill opens the Griffin31 account at the beginning of the work, and the `remediate` skill applies Griffin31 recommendations in the customer's Microsoft admin portals.